Rafael's tool for an AI assistant promises to return alerts as a structured list. When the upstream weather service is unreachable, his code simply returns the sentence "Unable to fetch alerts" as ordinary text, and he considers the failure handled.

Under the Model Context Protocol (MCP), that path is wrong. A tool that declares an output schema, a description of the structured data it returns, must return structured content that conforms to the schema. A bare text result does not. The failure path has to be an error result, because error results are exempt from output schema validation. In the Ruby MCP SDK, a small helper produces one:

```ruby
def error_response(text)
  MCP::Tool::Response.new([{ type: "text", text: text }], error: true)
end
```

Rafael keeps his message and passes it to `error_response` whenever the fetch fails.